Indexing lag is the short delay, about 1-3 seconds, between a `session.status_idle` event in Claude Managed Agents (beta) and the appearance of the session's output files in `files.list`. The files are those the agent wrote to `/mnt/session/outputs/`. A list call made immediately on the event can come back empty for this reason, and the remedy is to retry once or twice.